An event-planning startup runs an assistant that saves notes for every wedding and conference it helps organize. A year in, the storage bucket is full of files about events that ended long ago, and nobody has opened them since.

Those files come from the memory tool in the Claude API, which lets Claude create, read, update and delete files that persist between sessions. Storage is client-side, meaning the startup's application runs each file operation against infrastructure it controls. Memory expiration is one of the safeguards that falls to that application. The recommended approach is to periodically delete memory files that haven't been accessed in a long time. For the startup, that could be a scheduled cleanup job that checks when each file was last accessed and removes the stale ones. The team picks the cutoff and the schedule.